**I assumed a callback timeout in Claude Desktop's `main.log` just means the user was slow. But mine swears they logged in right away.**

A slow sign-in is only one of two causes. When `main.log` records a callback timeout for a managed MCP server, either the user didn't finish signing in within the allowed time, or the authorization server rejected the redirect URI. Users get 30 minutes after clicking **Add**, or 120 seconds after clicking **Connect** before Claude Desktop 20.3155.0. A sign-in started from a test in the in-app configuration window has 120 seconds in every version. Since your user was quick, check the redirect URI registered with the authorization server, `http://127.0.0.1:53280/callback` by default, and then sign in again.